**Grouping Claude models by family: parse the ID?**

*I've been splitting model IDs on hyphens and looking for "opus" or "sonnet" to group them in a dropdown. Is that fine?*

Stop inferring the family from `id`. The Claude API's beta Models API (`GET /v1/models`) gives each model a `line` field that names its model line directly. Claude Opus 4.5 and Claude Opus 4.6, for instance, both report `opus`. The values are `haiku`, `sonnet`, `opus`, `fable` and `mythos`.

Your grouping code should cover two further cases. More lines may be added, so an unfamiliar value should not break it. The field is also `null` when a model belongs to no line, and in that case the `id` should not be used to guess one.